**Local or remote: comparing media events in the Zoom Video SDK for Web**

Several media events in the Zoom Video SDK for Web have similar names but report on different parties. The comparison below follows the event-handling guide in the partner-built Zoom plugin in Anthropic's knowledge-work-plugins repository. "Local" means the user running the application, and "remote" means another participant.

| Medium | Event | What it reports |
|---|---|---|
| Video | `peer-video-state-change` | A remote participant's video starts or stops |
| Video | `video-capturing-change` | The local capture state changes |
| Video | `video-dimension-change` | The video resolution changes |
| Audio | `current-audio-change` | The local audio state changes |
| Audio | `host-ask-unmute-audio` | The host requests an unmute |
| Audio | `active-speaker` | The active speaker changes |
| Audio | `auto-play-audio-failed` | The browser blocked autoplay |
| Share | `active-share-change` | Someone starts or stops sharing |
| Share | `passively-stop-share` | The user is forced to stop sharing |
| Share | `share-privilege-change` | Share settings changed |

The first two rows form the clearest pair. The guide states that `peer-video-state-change` covers remote video and not the user's own, so an application that wants to follow its own capture state listens to `video-capturing-change` instead. `video-dimension-change` answers a different question, namely whether the resolution has changed.

Among the four audio events, `current-audio-change` is the counterpart for the local user's sound. The other three arise from a host's request, a change in who is speaking, and a browser decision.

Sharing divides by cause. `active-share-change` marks the beginning or end of someone's share, `passively-stop-share` marks a forced stop, and `share-privilege-change` marks a change of settings.